# Decision guide: how much access should a Terraform pipeline get?

A pipeline that runs the Anthropic Terraform provider on the Claude API authenticates through a Workload Identity Federation profile. The profile names a federation rule, and the rule targets a service account. That account is an identity and nothing more: workspace memberships and rules supply its abilities. Two settings cap each token, the rule's `oauth_scope` and the account's `organization_role`, and an action must be allowed by both.

| The pipeline manages | Rule scope | `organization_role` |
|---|---|---|
| Resources inside a workspace | `workspace:developer` | `developer` (the default when the optional argument is omitted) |
| Organization resources | `org:admin` | `admin` |

**Choose the first row** for a team that deploys into its own workspace. Such a workflow can't manage workspaces, service accounts, federation issuers, or federation rules, all of which are organization resources.

**Choose the second row** only when the pipeline must manage organization resources, subject to federation's permission limits. An `org:admin` rule aimed at a `developer` account doesn't work, because the role is too low. Create the `org:admin` rule in the Claude Console.

**Rule out a shortcut.** Parking a long-lived organization admin credential on a shared runner exposes it, because other providers, provisioners, and external data sources in the configuration can all read the environment.

**Then settle which workspace is meant.** A rule may cover every workspace, or several. In either case the pipeline's profile file identifies the intended one in its `workspace_id` setting.